**Forked a plugin template that ships `.lsp.json` and a `monitors/` folder. Do those leftovers change how it's classified?**

They can, so remove any you don't need. For the `reach` field in the Claude Enterprise Plugins API, three file locations count as declarations:

- `monitors/monitors.json` counts as a monitor, a background command that keeps running during a session.
- `.lsp.json` at the plugin's root counts as an LSP (Language Server Protocol) server.
- Any file in a `workflows/` folder at the plugin's root counts as a workflow, a script that Claude Code can run.

One of them is enough to make the version `privileged`, unless it is already `remote` because it declares an MCP server, a CLI, or something that counts as one.